iOS 14.5+ is the version to keep in mind when file downloads behave inconsistently in a Zoom Virtual Agent iOS app. Inconsistent downloading is named as a common issue in the iOS troubleshooting guide for the virtual-agent skill of the Zoom plugin, a partner-built Claude plugin in Anthropic's knowledge-work-plugins repository. According to that guide, iOS 14.5+ support paths are required for download behavior that goes through WKWebView.